No hand-written JSON Schema types appear in this PHP model for Claude structured outputs:

```php
use Anthropic\Lib\Concerns\StructuredOutputModelTrait;
use Anthropic\Lib\Contracts\StructuredOutputModel;

class Plant implements StructuredOutputModel
{
    use StructuredOutputModelTrait;

    public string $name;
    public int $count;
    public float $height;
    public bool $flowering;
    public array $colors;
}
```

In order, the properties become `"string"`, `"integer"`, `"number"`, `"boolean"` and `"array"`. Had one been typed as another `StructuredOutputModel` class, it would be a nested object. The Claude PHP SDK does this through type inference from native PHP 8 types.